**Simplest curl command to list files on the Claude API**

*I just got my API key and want to try something from the terminal before writing code. What do I type to list my files?*

Put your key in the `ANTHROPIC_API_KEY` environment variable and run this:

```bash
curl https://api.anthropic.com/v1/files \
    -H 'anthropic-version: 2026-10-21' \
    -H "Authorization: Bearer $ANTHROPIC_API_KEY"
```

That calls the List Files endpoint, `GET /v1/files`, at `api.anthropic.com`. The key travels as a bearer token in the `Authorization` header, and `anthropic-version` is set to `2026-10-21`. A 200 response is JSON with a `data` array of file metadata and a `next_page` cursor. With no `limit` given, you get up to 20 files per page.